When several variances cross their materiality thresholds at once, the one with the largest absolute dollar amount comes first because it has the biggest P&L impact. Next is the largest percentage variance, a possible sign of a process issue or error. Third comes any variance moving in an unexpected direction, fourth an item that had been on track and is newly off, and fifth a cumulative or trending variance that grows each period. This ranking is the investigation priority in the variance-analysis skill of Anthropic's finance plugin.